Deprecation markings for older Claude 4 models reached the Go library `anthropic-sdk-go` in two steps. On 2026-04-14, release 1.36.0 flagged both Claude Opus 4 and Claude Sonnet 4. Claude Opus 4.1 was not part of that entry; its deprecation came on 2026-06-05 with release 1.47.0 of the Anthropic Go SDK.